A developer of a crossword-construction helper wants to save one strange agent run as a file for a colleague and is about to write a throwaway export script. No script is needed for a Claude Managed Agents (beta) session. The transcript in the Claude Console session viewer lets Developers and Admins filter the events and then copy them or download them as JSON.

The steps are short: select the session at `platform.claude.com/sessions`, filter the transcript's events to the ones that matter, and choose copy or download. The transcript groups the conversation by model request. It includes thinking, tool calls with their inputs and results, and message text as it streams, so the developer can read what led up to the bad clue before deciding what to export.